An effort sweep sends one prompt to a Claude model at every effort level and compares the tokens and time that each level uses. Effort is the Claude API setting for how many tokens Claude spends on a response. Anthropic recommends a sweep on two occasions: when adopting a model and when tuning a route in an app. The prompts should be real requests from the app, and the developer should read the answers as well as the counts.